**Does the "Communicating clearly" prompt text actually change Claude Fable 5.2's reports, and must I use it verbatim?**

It had observable effects. That text is a system prompt section Anthropic suggests for final reports and handoffs, asking for self-contained, plainly worded messages aimed at an intelligent reader with little context. In Anthropic's testing on agentic tasks, it made Claude Fable 5.2's final reports less dense and cut down on semicolons. On workflow automation tasks, sentences got shorter too.

Verbatim use isn't required. Tailor the text to the people who read the reports and to your product. Depending on the use case, you might add instructions about length or name specific details that the model should include.